Three of the five Claude Platform learning resources have addresses on platform.claude.com: the Claude Cookbook, the use case guides and the Glossary. Reaching the other two means going to a different host. A link to https://github.com/anthropics/claude-quickstarts on GitHub opens the Quickstarts, and a link to https://academy.claude.com/courses on academy.claude.com opens the Courses.